**Aggregate (GPLv3)**

An "aggregate", in the GNU General Public License v3.0, is a compilation of a covered work with other separate and independent works in or on a volume of a storage or distribution medium. The other works must not be by their nature extensions of the covered work or combined with it to form a larger program. The compilation and its copyright must not be used to limit users' access or legal rights beyond what the individual works permit. Including a covered work in an aggregate does not make the license apply to the other parts. The anthropics/skills repository reproduces this license for FFmpeg 7.0.2.